Code execution on the Claude developer platform, the feature in which Claude writes code and Anthropic runs it in a sandbox, is generally available according to the Building blocks workshop README in `anthropics/cwc-workshops`. The Files API, which the workshop's `01_code_execution.py` uses to upload a CSV for that sandbox, has a different status: the README lists it as in beta, under the identifier `files-api-2025-04-14`.